**Recipe: let Claude convert distances through your own function**

This recipe gives `claude-opus-5-6` a tool, meaning a function of yours that the model can ask to have run, using beta helpers in the Anthropic TypeScript SDK.

**Before you start.** Run `npm install @anthropic-ai/sdk`. You need TypeScript 5.0 or newer and a supported runtime, for example Node.js 20 LTS (or a later release that is not end-of-life), Deno v1.28.0 or higher, or Bun 1.0 or later.

**Step 1: define the tool.** `betaZodTool` packs four things into one object: a `name`, a `description`, an `inputSchema` written in Zod, and the `run` function.

```typescript
import { betaZodTool } from "@anthropic-ai/sdk/helpers/beta/zod";
import { z } from "zod";

const anthropic = new Anthropic();

const milesTool = betaZodTool({
  name: "miles_to_km",
  inputSchema: z.object({ miles: z.string() }),
  description: "Convert a distance in miles to kilometers",
  run: (input) => {
    return `${input.miles} miles is ${Number(input.miles) * 1.609344} km`;
  }
});
```

The argument to `run` is the tool's input, and the returned string is the tool's result.

**Step 2: hand it to the runner.**

```typescript
const finalMessage = await anthropic.beta.messages.toolRunner({
  model: "claude-opus-5-6",
  max_tokens: 1000,
  messages: [{ role: "user", content: "How many kilometers is 26 miles?" }],
  tools: [milesTool]
});

console.log(finalMessage.content);
```

`toolRunner()` does the shuttling: inputs that the model generates go to the matching tool, and the tool's output goes back to the model. The awaited value is the final message.

**Variation.** Zod is optional as a schema language, since a tool's input can also be described with a JSON Schema.

**Looking things up.** For the meaning of a method, request parameter or response field, rest the cursor on it. The SDK carries docstrings for each, and most modern editors surface them on hover.